# Questions from teams that script EFS storage with the Admin API

Enterprise Frontier Safeguards (EFS) is in beta. Its customer-owned storage keeps a workspace's Sealed Safety Data in a bucket in your own cloud account, and the Admin API can register, check, and attach an Amazon S3 bucket for it.

**Does the Admin API supply the setup file?** No, that part stays in the Claude Console, which fills in your values. An Organization Admin opens the Data retention page, selects **Organization** at the top, clicks **Finish setup** beside the registered bucket, and stops at **Create in AWS**.

**Can we come back for the file later?** Only until **Test setup**, the Console's check of your AWS resources, passes. After that the Console stops showing the file and its commands, so save both.

**The file's header names a different region than ours. Which one applies?** The region entered in the **Connect storage** dialog applies, for every resource. For a new bucket, run only the dialog's file, which creates seven IAM roles.

**Must we use CloudFormation or Terraform?** No. You can create the resources another way if they match the file. In **Create in AWS**, select **CloudFormation** to download the template, then select **Your own tooling** and note the external ID and the role ARNs. Copy every setting, because the test compares parts of your setup with the template. Substitute your values for the `${…}` placeholders, with `aws` as the partition.

**Our tooling adds an expiry rule to every bucket. Is that a problem?** Yes. The test fails when the bucket has an extra rule that expires objects, and also when a required lifecycle rule is missing. Copy the template's lifecycle rules, S3 Inventory configurations, and bucket policy, and add no other lifecycle rule.